HCL BigFix, HCL AppScan, and the Actian AI analyst were the first HCLSoftware products named to have Claude embedded, in Anthropic's October 21, 2026 announcement of its partnership with HCLTech. HCL BigFix is for endpoint management, HCL AppScan is for application security testing, and the Actian AI analyst is for data and analytics.